To have Google Workspace provision people into Claude automatically through SCIM, an admin on an Enterprise plan or eligible Console organization needs two credentials from Claude's WorkOS setup flow: an Endpoint URL and an Access token. Google also needs a mapping from `primaryEmail` to Claude's email field, after which provisioning is enabled and saved. These entries are made by clicking "Configure autoprovisioning" under Autoprovisioning in the Claude app's settings. That option may have to be enabled in Google Workspace admin settings beforehand.